Yusuf, a backend architect, configured Claude Code to open every explanation with a Mermaid diagram. The main chat does so, but he wonders why the helper he delegates code searches to is untouched by the rule.

His configuration is an output style, a set of instructions for Claude's role, tone, and response format. Its reach has a boundary. Output styles apply to the main conversation and to a fork, which inherits the parent's whole conversation and system prompt.

The helper is a different kind of subagent, one that works on a focused task in a separate context. Subagents other than forks run their own system prompt, so an output style doesn't change how they respond.

If Yusuf wants the diagram rule to carry over, a fork brings it along. Otherwise, the rule belongs in that subagent's own instructions.